A student named Anders starts a new C++ file for his capstone project, a Windows app that shows what people say in a Zoom meeting as text. Before writing any logic, he wants to know what to put at the top of the file.

Closed captions and live transcription in the Zoom Windows Meeting SDK require two headers, as listed in the Windows captions guide of the Zoom plugin, a partner-built Claude plugin in Anthropic's knowledge-work-plugins repository:

```cpp
#include <meeting_service_interface.h>
#include <meeting_service_components/meeting_closedcaption_interface.h>
```

The first header, `meeting_service_interface.h`, has no folder prefix. The second, `meeting_closedcaption_interface.h`, sits in the `meeting_service_components` folder, so Anders has to write that prefix in the include line. The guide's own listener header, `ClosedCaptionControllerEventListener.h`, includes that second file and declares a class derived from `ZOOMSDK::IClosedCaptionControllerEvent`.